The `/claude-api` skill in Claude Code got a new default for building agents in version 2.1.326, dated November 16, 2026. It began to build them on Managed Agents. The default had one exception: when you wanted to host the agent loop yourself, the skill did not apply the Managed Agents default.